# Decision guide: what replaces a prefill on Claude Sonnet 5.6

A prefill is an assistant turn placed last in a Messages API request so that the model continues from it. Code written for Claude Sonnet 4.5, Claude Sonnet 4 or Claude Haiku 4.5 may rely on one. Claude Sonnet 5.6 answers such a request with a 400 error:

```text
This model does not support assistant message prefill. The conversation must end with a user message.
```

The right substitute depends on the job that the prefill did.

| The prefill was there to | On Claude Sonnet 5.6 |
|---|---|
| Fix the output format | Use structured outputs, which take a JSON schema for the response |
| Produce a classification label | Use structured outputs, or tools with enum fields |
| Skip a preamble | Request a direct answer in the system prompt |
| Prevent an unwanted refusal | Write clear instructions in the user message, which is usually enough |
| Resume an interrupted response | Move the continuation to the user message |
| Remind the model of context | Place the reminder in the user turn |

For a continuation, the user message can quote the interrupted text: "Your previous response was interrupted and ended with `[previous_response]`. Continue from where you left off."

Choosing structured outputs brings a second decision: which values can be absent from the input text? If a schema demands a value that the text lacks, Claude Sonnet 5.6 can invent one or fail to match the schema. The same applies to strict tool use. A prompt that asks for `null` is not sufficient, so the schema itself has to permit it, for example with an `anyOf` branch:

```json
{ "anyOf": [{ "type": "string" }, { "type": "null" }] }
```